**Is Claude in Microsoft Foundry still only a preview?**

No. Anthropic announced that Claude models became generally available in Microsoft Foundry, hosted on Azure. The announcement was titled "Claude in Microsoft Foundry is now generally available," and availability took effect on the day it was published. The earlier Foundry Preview did not disappear: it became the option called "hosted on Anthropic," which is one of two ways to run Claude in Microsoft Foundry. The other is the "hosted on Azure" option, in which Claude runs in the customer's Azure environment.